**Q: Our system prompt dates from an older Claude that needed nagging to be thorough. Can we reuse it unchanged on Claude Opus 4.6?**

Tune it first. Claude Opus 4.6 explores more up front than previous models, especially at higher `effort` settings. That early work often improves the final result, but the model may collect extensive context or chase several research threads that nobody requested. Three adjustments help:

1. Swap blanket defaults for targeted guidance. "Default to using [tool]" becomes "Use [tool] when it would enhance your understanding of the problem."
2. Delete over-prompting. Lines like "If in doubt, use [tool]" now cause overtriggering, since tools that earlier models underused are likely to trigger appropriately.
3. If Claude Opus 4.6 remains too aggressive, fall back on a lower `effort` setting.